# Three limits of free models in Zoom RTMS integrations

The Zoom plugin, a Claude plugin published in the anthropics/knowledge-work-plugins repository, has a guide on connecting RTMS to AI services for transcription, analysis and meeting assistants. RTMS clients receive audio and transcript data from Zoom meetings, webinars and Video SDK sessions. Part of the guide considers what happens when the AI side is a free model reached through OpenRouter, and it names Gemma, Qwen and DeepSeek as those models. It identifies three limitations: no image support, context limits and rate limiting.

**No image support.** According to the guide, these free models cannot analyze screen shares. It offers two ways around this: use a paid model, or skip image analysis.

**Context limits.** A context limit caps how much text a model can take in at once, so a long transcript may fail. The suggested remedy has two parts. Chunking splits the transcript into smaller pieces, and incremental summarization builds the summary piece by piece.

**Rate limiting.** An application using the free models may get 429 errors. Here the guide advises retry with backoff, which means waiting before sending a failed request again, together with staggering requests so that they are spread out in time.

The three differ in how firmly the guide states them and in where the fix lies. The screen-share impact is stated flatly ("Can't analyze screen shares") and is handled by the choice of model or feature. The other two impacts are possibilities ("may fail", "May get 429 errors") and are handled in how the application sends its requests.